`Tools = [new ToolUnion(new MemoryTool20250818())]` enables the memory tool on a request in the Claude API C# SDK. `MemoryTool20250818` is the tool's class, constructed without arguments and wrapped in a `ToolUnion`. The memory tool is non-beta, so the line belongs on the `MessageCreateParams` from `Anthropic.Models.Messages` that is passed to `client.Messages.Create`.

```csharp
var message = await client.Messages.Create(new MessageCreateParams
{
    Model = "claude-opus-5-6",
    MaxTokens = 1024,
    Tools = [new ToolUnion(new MemoryTool20250818())],
    Messages = [ new UserMessageParam { Content = "Hello, Claude" } ],
});
```